**Q: My understanding is that Claude Tag stays silent in Slack until somebody types @Claude. Is that the whole story?**

No. Tagging @Claude in a thread is one way to use Claude Tag, Anthropic's product that brings Claude into chat tools like Slack, but it is not the only way Claude joins in. Claude Tag can also follow conversations and decide when to participate in the chat. To make that decision, it draws on three things: the context available to it, its memory, and any standing instructions it has been given. An explicit mention hands Claude a specific task, while these three inputs guide when it takes part otherwise.